**Q: Give me a rule of thumb for picking a code execution version on the Claude API. I keep second-guessing the date suffix.**

Ask what the request needs. For Bash commands and file operations alone, `code_execution_20250825` is enough, and it behaves identically on every supported model.

Move to `code_execution_20260120` or later in these cases:

- You want programmatic tool calling, meaning sandbox code calls the request's other tools.
- You want REPL state persistence.
- You use `web_search_20260209`, `web_fetch_20260209` or later versions of those tools, which require `code_execution_20260120` or later as their code execution version.

```python
tools=[{"type": "code_execution_20260120", "name": "code_execution"}]
```

That Python snippet won't unlock the first two features on Claude Haiku 4.5, which lacks both programmatic tool calling and REPL state persistence.